**How do the clinical experts at Carta Healthcare actually influence what the AI does? Do they file bug reports?**

Their main lever is the prompt. Carta Healthcare's Lighthouse platform uses Claude for clinical data abstraction, which means turning patient records into data ready for a clinical registry. When a trained abstractor notices that Lighthouse is getting a particular registry data point wrong, the abstractor explains why: which edge cases apply, how the finding tends to be documented, and what the current prompt leaves out. That explanation becomes a direct input to how Claude handles the field. Anthropic's April 8, 2026 article on the company describes prompting as the mechanism through which clinical expertise directly shapes how Claude reasons.